**Q: Our cluster has a Helm chart called `mcp-tunnel` running an image named `mcp-proxy`. Is that a supported Claude Enterprise tunnel release?**

That pair of names identifies the MCP tunnels research preview. Its Helm chart, chart 2, is named `mcp-tunnel`, and its proxy image is `mcp-proxy`. Use the image as the stronger clue, because `mcp-tunnel` is also the default install name in current Helm commands.

Confirm it on the tunnel's page under **Organization settings > Tunnels** in claude.ai. If the banner says "This is a beta tunnel", you can't upgrade in place and must replace the tunnel. Never change the old install's chart: with Argo CD or `helm template`, nothing stops chart 3 from replacing it.